**Q: What makes the clinical-trial-protocol skill flag a device as significant risk?**

A: Four yes-or-no questions do most of the work in the IDE risk determination (Step 2A.4) of this skill from Anthropic's anthropics/healthcare repository. A "yes" to any of them is a Significant Risk (SR) signal. Is the device implanted, meaning permanent, in place more than 30 days, or an invasive implant? Does it sustain or support life? Is it of substantial importance to diagnosis or treatment? Could its failure cause serious injury or death? The fifth factor, precedent, works differently. Claude checks whether similar devices were classified as SR or as Non-Significant Risk (NSR) and matches that precedent. The whole assessment is made per 21 CFR 812.3(m).